**A permitted link redirects to another host. Will `web_fetch` follow it, given that the first URL passed?**

Only if the destination passes as well. When your organization has set allowed or blocked domains for web fetch on the Claude Console's **Capabilities** page, a URL fetched in a Claude Managed Agents session (beta header `managed-agents-2026-04-01`) has to clear the organization's list and the agent's per-tool lists (`allowed_domains` or `blocked_domains` on the toolset entry). That check covers every URL that a redirect leads to, not just the starting address. Suppose a page on `docs.example.com` redirects to `ads.example.com`, which the agent blocks: the destination fails the check. If any list excludes a URL, the `web_fetch` call returns an error result to the agent.